Bringing a Slack channel under Terraform was supposed to be routine for a solar installer's developer. An organization owner mentions that Claude's work in the site-survey channel is tied to a locked-down pool, and the developer has no idea what value the configuration needs.

That pool is a restricted runner pool in Claude Tag, whose API is in beta and limited to Claude Enterprise organizations. Whenever a channel or workspace stores one, the resource's `environment_id` setting has to hold the pool's ID, which starts with `ccpool_`.

There is no need to ask around for the value. Read the channel with the `anthropic_beta_claude_tag_slack_channel` data source, or the workspace with `anthropic_beta_claude_tag_slack_workspace`, and take `settings.environment_id` from the result. Put that ID into the resource's `settings`. Omitting it would make Terraform try to clear it, and that apply fails with `runner_pool_restricted`.